Omar built a small web page that sends questions to Claude Code behind the scenes and shows the answers. Testers complain that the page sits still and then displays a whole message at once. He wants to show output while it is still being produced.

The Claude Code CLI flag `--include-partial-messages` adds partial streaming events to the output, which his page can read as they come. Two other options must accompany it: `--print` (short form `-p`, which runs a query and exits) and `--output-format stream-json`. The full command looks like this:

```bash
claude -p --output-format stream-json --verbose --include-partial-messages "query"
```

If Omar's backend currently uses the `text` or `json` output format, he has to move it to `stream-json`, because the flag requires that format.